Tomás keeps a spreadsheet of every add-on his small research firm connects to Claude, with a column for the actions each one lets Claude perform. A colleague has asked to use an expert-interview service, and Tomás needs to fill in that column before saying yes.

For the Guidepoint plugin in the Claude marketplace, the entry is short. Under its Tools heading, the listing names exactly one tool:

```
search_library
```

A tool here is a named capability the plugin makes available to Claude. Guidepoint describes the plugin overall as giving real-time access to trusted expert knowledge, with Claude pulling verbatim excerpts from 100,000+ compliance-reviewed expert interview transcripts and linking each source transcript inline. Tomás writes `search_library` in his column as the single tool Guidepoint lists.